The "not enabled" error is a 400 Bad Request with type `invalid_request_error` and the text "Compliance API is not enabled for this organization". The key in the request is valid. The cause is that the Compliance API is off for the organization or parent organization the key belongs to, which includes the case where an administrator turned it off. Enable the Compliance API, then resend the request.